Mountain-hut wardens receive trail-condition reports from an agent whose API responses travel over a slow radio link, and most of each payload is page text nobody opens. The agent runs `claude-opus-5-6` on the Claude API with web search and dynamic filtering, meaning Claude writes code that sifts search results before reading them.

The setting that fits is `response_inclusion`, accepted by `web_search_20260318` and later. Its default, `"full"`, keeps everything. With `"excluded"`, the API drops each nested `server_tool_use` block and its result block when a completed code execution call in that same response already consumed them.

```python
tools=[{"type": "web_search_20260318", "name": "web_search", "response_inclusion": "excluded"}]
```

The payload gets smaller, while token usage stays where it was, since Claude reads the code's output and not those blocks. Results from direct calls, or from code execution calls that paused, still arrive in full.